**One tool's text read as another tool's answer**

A build log comes back from one tool while a separate approval call is still in progress, and a line in the log reads like that approval's outcome. Claude sometimes treats text like this as the true result of the call that hasn't finished. The situation arises with async tools on Claude Platform, where a result may show up long after its call. Since the Claude API can't block the confusion, assume it can occur and design the application so that a mistaken reading doesn't release a risky step.